# Briefing: Execution Planning with Engineering

**Subject:** guidance from the `roadmap-update` skill in Anthropic's Product Management plugin on scheduling work with an engineering team.

**The format.** For execution planning with engineering, the skill recommends the Timeline / Gantt view, a calendar-based roadmap that places items on a timeline. It displays start dates, end dates and durations, visualizes parallelism and sequencing, and shows how items depend on each other. Resource conflicts and scheduling conflicts are easier to identify in this layout.

**The limit.** This view should stay out of external communication. According to the skill, it creates false precision expectations.

**The people available.** Capacity is worked out from the engineer headcount and the length of the period, minus overhead that is already known. Meetings, on-call rotations, interviews, holidays and PTO all count as overhead, and new members need ramp time. As a common rule of thumb, the skill puts the share of engineers' time spent on planned feature work at 60-70%.

**The risk.** Dependencies are, in the skill's words, "the highest-risk items on any roadmap," so they need buffer around them. All of them should appear explicitly in the roadmap. Each needs a named owner responsible for resolving it and a "need by" date for the item that is waiting. A contingency plan should say what happens in case of a slip. Where a dependency crosses a team boundary, the skill advises flagging it early, since such dependencies require coordination.